**Decision guide: the starting state of "Allow members to add previous Claude Science app work"**

Claude Science (beta) has moved from a standalone desktop app into Claude. On Team and Enterprise, the setting **Allow members to add previous Claude Science app work** decides whether members can bring their app work into the organization. Its starting state depends on the organization, and on whether the admin has gone through **Set up**, the flow in **Organization settings > Claude Science** that turns Claude Science on.

| Organization | Behavior of the setting |
|---|---|
| Data and compliance configuration not supported yet | If the setting is available, it stays off until an admin turns it on. |
| HIPAA or FERPA compliance, customer-managed encryption keys (CMEK), or zero data retention for Claude Code | **Set up** doesn't turn it on. An admin turns it on in **Organization settings > Claude Science**. |
| Any other Team organization | It is on unless the admin turned off the app's setting "Allow members to access Claude Science work previously saved on their computer." Either way, it starts on during the first **Set up**. |
| Any other Enterprise organization | It matches the choice made in the app, or is off if none was made, until the first **Set up**. In **Set up**, it is on by default. |

**To allow adding work,** admins in the first two rows have to switch the setting on themselves.

**To block adding work,** admins in the last two rows should turn it off during **Set up**, even if they had turned off the equivalent setting in the app.

Leaving the setting off deletes nothing. Members' work stays where it is and can be added once the setting is on. The exception is HIPAA: organizations with HIPAA compliance enabled can't add work after March 31, 2027.